**Code review: a shell script that detaches a Claude Tag Bundle**

The script under review calls Detach Bundle, a beta Claude API organization endpoint that detaches a Claude Tag Bundle from a Slack channel or workspace, and prints one field of the reply.

```bash
curl https://api.anthropic.com/v1/organizations/claude_tag/bundles/$BUNDLE_ID/targets/$TARGET_ID \
    -X DELETE \
    -H 'anthropic-version: 2026-10-21' \
    -H 'anthropic-beta: experimental-claude-tag-2026-10-21' \
    -H "Authorization: Bearer $ANTHROPIC_API_KEY" \
  | jq -r '.id'
```

**Request: approved.** The URL, the `DELETE` method and the bearer authorization are correct. Both `anthropic-version` (a string) and `anthropic-beta` (an array of AnthropicBeta values) are optional headers for this endpoint, and the values here, `2026-10-21` and `experimental-claude-tag-2026-10-21`, match the ones in Anthropic's example request.

**`.id`: change requested.** A successful call returns a `BetaClaudeTagDeletedBundleTarget` object, and its `id` field is deprecated. The replacement is `bundle_target_id`, a string containing the identifier that the Bundle Target had. The two fields always hold the same value, so switching to `jq -r '.bundle_target_id'` leaves the printed output unchanged.

**Confirmation: suggestion.** The script prints a field without checking that the detach happened. The confirmation object has `type` set to `"bundle_target_deleted"`, and testing for that value first would separate success from an error body.

**Input check: suggestion.** `BUNDLE_ID` fills the `bundle_id` path parameter, which is the Bundle's identifier. Such identifiers start with `capp_`, so the script can reject any value that lacks the prefix before it sends the request.